The evaluator-optimizer workflow is Anthropic's agent pattern for outputs that need iterative refinement, and it addresses the problem of first-draft quality not being good enough. Anthropic lists technical documentation, customer communications, and code generation against specific standards as suitable uses. The pattern can generate better outputs through structured feedback loops, with the tradeoff that it multiplies token usage and adds iteration time.